An operations engineer's script checks that a registration token is still valid before it launches a machine for a Claude Code session. On one host whose clock drifts, fresh tokens are rejected as expired.

The script is a `spawn-runner` hook in Claude Code self-hosted environments (public beta on Team and Enterprise plans). The token is the work order, a signed JWT that the new runner registers with, and the check reads its `exp` claim. The mistake is comparing `exp` with the local clock.

The orchestrator passes the hook `CLAUDE_RUNNER_ORDER_SERVER_TIME`, the server time taken from the HTTP `Date` header of the poll response. A hook that verifies `exp` should compare against this value instead of the local clock, which tolerates skew. The variable is empty when the gateway omitted the header, so the script has to handle an empty value as well.